# Telling apart two certificate errors in an MCP tunnel

Two messages from a Claude Enterprise MCP tunnel mention certificate authorities (CAs), yet they lead to different procedures.

## `certificate signed by unknown authority`

In the tunnel client's log, this error is resolved in the forward proxy setup. Start the forward proxy instructions at **Choose what the forward proxy inspects** and continue to **Continue the deployment**, which offers several cases. The case for a running stack applies when the tunnel client logged the message. If the setup component logged it, the case for a failed setup applies instead.

## `the CA that you supply is not usable`

Setup logs this error about your own CA, the one you provide for the tunnel. The rest of the message states which requirement is unmet. When meeting it takes a new CA, there are two paths.

The first covers a CA that can't issue a server certificate for the certificate's full 90 days. The fix is the procedure for replacing your own CA. If the refused CA is currently in use, nothing gets revoked at this point, because requests fail immediately on any install still using a revoked CA.

The second covers every other reason. Add the new CA to the tunnel before supplying it to setup.

On a first install, go back to **Your own CA** in the Helm certificate setup or the Docker Compose certificate setup, and repeat it with the new CA.

## Quick test

| Question | Unknown authority | Supplied CA not usable |
| --- | --- | --- |
| Which log? | Tunnel client or setup | Setup |
| What to examine? | The forward proxy | Your own CA |